**Decision guide: can this task be done through the Pliant connector for Claude?**

Pliant is a corporate card and spend management platform with a connector in the Claude marketplace. The cases below match common tasks against what Pliant's listing describes.

**If the task is setting up people and teams,** the connector covers it. A user can invite and update members and organize teams and budgets. Listed tools, meaning the named actions Claude can call on, include `create_team`, `add_team_members` and `assign_project_team`. For scaling back, there are `demote_team_managers`, `deactivate_member`, `deactivate_team` and `delete_teams`.

**If the task concerns a card,** it fits as well. Requesting a card, changing a limit, locking or unlocking a card, and approving a request are all supported. Card requests and limit changes still go through the organization's approval rules.

**If the task is bookkeeping on a transaction,** the available actions are to comment on it, categorize it, assign it or split it.

**If the task is keeping accounting data current,** the connector handles four kinds of record: suppliers, projects, categories and VAT rates.

**If the task is paying someone,** the connector is the wrong route. According to Pliant's listing, it cannot transfer money or initiate payments. Two names in the tool list, `create_transfer_draft` and `create_beneficiary`, touch on that subject, yet the listing's statement that the connector moves no money applies regardless.